**Review notes on a macOS support runbook for Claude Desktop on 3P**

A help desk drafted four runbook lines for Macs running Claude Desktop on third-party (3P). Each line needs a correction.

**Draft: "Install the machine profile and leave the existing user profile in place."**
A Mac that has both a user profile and a machine profile for the app can open to the standard claude.ai sign-in screen. Rewrite the step in this order: copy any keys that are still needed into the machine profile, then remove the user profile.

**Draft: "If the sign-in screen appears, check the managed location only."**
Checking one place can mislead the technician. A common cause of that screen is a configuration written to the local config file while the administrator looks at the managed location, or the other way around. Confirm where the configuration was actually written.

**Draft: "A configuration error means the profile never arrived."**
The error shows that the app read a configuration and can't use it. Examples include a missing or invalid key that the chosen provider requires, and a macOS configuration profile that sets `inferenceProvider` to a value the app doesn't recognize. Windows policy under `HKLM` and the root-owned policy file on Linux produce the same error for an unrecognized value.

**Draft: "The diagnostic report contains no user content, so forward it unopened."**
The report's `.zip` file holds configuration state, application logs, and environment details, and it omits conversations. Its log lines can still quote a file, a message, or a tool's output, and can name files, folders, chats, and tasks. The app masks details that match known patterns, such as email addresses and common access token formats. Add a step to review the files before sending.